A paralegal at a small litigation shop has been asked to lay out what the plaintiff must prove on each count of a new complaint, and she wonders whether a generic checklist is safe to rely on. The claim-chart skill in the Litigation Counsel plugin (litigation-legal), part of Anthropic's claude-for-legal GitHub repository, includes a reference file named element-templates.md. It gives baseline element lists for common civil causes of action and affirmative defenses. The file warns, "These are a baseline, not the controlling law." What controls is her own jurisdiction's statement of the elements, found in the governing statute or the pattern jury instruction. That means CACI in California, NYPJI in New York, the federal circuit's pattern charge, or a state-specific pattern. She should confirm the list against that authority before any mapping starts.